Medium blue `#BDD7EE` with black bold text marks check rows and key totals. Light blue `#D9E1F2` with black bold text marks column headers like FY2024A and FY2025E. Dark blue `#1F4E79` with white bold text marks the section headers that title the Income Statement, Balance Sheet and Cash Flow Statement. These fills are the defaults, overridden by a template's scheme or a user's request, of the 3-statement-model skill in Anthropic's anthropics/financial-services repository.